**Worked example: budget pacing in Claude Cowork**

*The job.* Austin Lau manages growth marketing at Anthropic, and his work includes budget pacing for performance marketing, which means tracking daily spend and run rate to estimate progress to goal. In June 2026 he described the usual options: export each channel's daily spend by hand and paste it into Google Sheets, or pay for a third-party tool to extract, transform and load the data.

*The setup.* Claude Cowork, in the Claude desktop app, works by bringing Claude to the work. The user points it at a folder or connects it to familiar apps, describes an outcome, steps away and returns to finished work. Lau connects it to Google Ads and Meta Ads and creates a live artifact, which he describes as "basically an HTML dashboard". It pulls in daily spend automatically and calculates pacing. He tells Claude in plain English how to filter campaigns, and because the ad platforms are integrated through his connectors he can update the dashboard at any time.

*The check.* Lau's checklist for a Claude Cowork-shaped task has five ingredients, and a good candidate hits a few rather than needing all of them. He credits budget pacing with four:

- More than one thing goes in: every channel's spend.
- A file comes out: the dashboard.
- You'll do it again: he reruns it constantly.
- The middle is the boring part: the download-copy-paste grind.

The remaining ingredient is already knowing what good looks like, which Lau defines as being able to judge output as right, wrong or 70% there within 15 seconds. Under his checklist the person keeps the two decisions, what is wanted and whether the result is right, and hands off the extract, compile, reconcile and reformat steps between them.